**Platforms with an organization-level switch for the MCP connector**

Organizations on the Claude API, Claude Platform on AWS, or Claude Models on Google Cloud (Anthropic managed) have an admin control for disabling the MCP connector, the beta feature through which requests reach remote Model Context Protocol (MCP) servers. No other platform provides that control, including Microsoft Foundry, where the connector itself runs in beta. On the three platforms that do, the control is the Claude Console setting named **Allow access to the MCP connector**.